**Looking inside sessions that are still running**

Listing the events of `running` sessions too is one way to discover tool calls that need an answer, and holding a stream open is the other. A Claude Managed Agents (beta) client needs one of them when a session has async tools, the setting under which an agent carries on with other work during its calls. Both approaches take over the job that a webhook did for the client before.